Streamed responses must be left unread by middleware in the Anthropic PHP SDK, because a streaming body has no way to be rewound. For other responses, middleware (your code around each HTTP request) may read the body, on the condition that the SDK can still decode it afterward. Two techniques meet that condition: rewind the body before returning the response, or attach a fresh body by returning `$response->withBody(...)`.